A penetration-testing consultancy is building a report-writing helper on Claude and plans to join Anthropic's program for cyber work. It has two zero-retention workspaces, one older and one newer, and must decide which of them carries the helper's traffic.

The program is the Cyber Verification Program, and the answer depends on how each workspace gets Zero Data Retention (ZDR).

- **Enterprise Frontier Safeguards (EFS):** the program can be used with EFS, but only on some platforms. EFS is in beta and writes Sealed Safety Data to storage the customer owns.
- **Legacy ZDR:** the organization needs a data retention exemption that covers the program.

If the newer workspace uses EFS, the consultancy checks that its platform is among those supported. If it prefers the Legacy ZDR workspace, it needs an exemption that specifically covers the Cyber Verification Program.